**Internal workloads on several Anthropic-run platforms without 30-day retention**

Picture a company with an existing legacy zero data retention (Legacy ZDR) arrangement whose internal tools call Claude through both Claude Platform on AWS and the Claude API. It would like those tools to use Covered Models (Claude models that otherwise need 30-day retention) while staying on Legacy ZDR. It can apply for that, for supported Covered Models and internal use. The application takes in both platforms, along with Claude Models on Google Cloud (Anthropic managed). What the company applies for is called a data retention exemption.